Plaintext advice, meaning advisor output that the client can read, is open only to some agents in Claude Managed Agents (beta). An advisor is the model a session's primary thread consults mid-turn, and a plaintext one such as `claude-opus-4-8` is valid only for an agent whose own model is `claude-opus-4-8` or below. Agents running Claude Opus 5 and later, Claude Sonnet 5.5 and later, Claude Fable 5.1, Claude Fable 5.2, Claude Mythos 5.1 or Claude Mythos 5.2 pair with redacted advisors only, so their clients cannot read the advice.